**Q: I used a dummy tool with `tool_choice: {type: "tool", name: "..."}` just to get clean JSON. Claude Fable 5.2 rejects it. What's the replacement?**

Use JSON outputs, since schema-valid JSON was your only goal. Claude Fable 5.2 returns a 400 error for both forced forms, `{type: "tool", ...}` and `{type: "any"}`.

For real tools, switch to `{type: "auto"}`, name the tool in an explicit instruction in the `user` turn, and set `strict: true` on the tool so the call matches your schema.

One exception applies. In an organization with customer-managed encryption keys, Claude Fable 5.2 offers neither JSON outputs nor strict tool use. There, keep `{type: "auto"}` and the instruction, leave out `strict`, and validate the tool input in your code.